**`BetaSelfHostedWork`**

`BetaSelfHostedWork` is the object type that the Claude API's beta Stop Work endpoint returns. It is the work resource, meaning that it represents a unit of work in a self-hosted environment. A successful call to `POST /v1/environments/{environment_id}/work/{work_id}/stop` responds with this object, and in the example 200 response its `type` field has the value `"work"`.